**What's the first thing to do before writing Claude code that targets a cloud provider instead of Anthropic's own API?**

List the features your code needs and look up each one's availability on the target platform. Working on the first-party Claude API does not guarantee that a feature works on Amazon Bedrock, Google Cloud Vertex AI, Microsoft Foundry or Claude Platform on AWS. Web search shows the spread: it is GA on the first-party API, not supported on Bedrock, and limited to the basic `web_search_20250305` version on Vertex AI. When the lookup says a feature is unsupported on your platform, two routes remain. You can use the first-party Claude API surface for that feature, or you can solve the problem with a different approach.